**Q: CI pipeline, no human in the loop, Claude Managed Agents with the `auto` permission policy. A tool call pauses for approval. What does my Python script send back?**

Answer `deny`. With `"permission_policy": {"type": "auto"}` set on the agent's toolset, a tool call can stop and wait for your approval, and the loop that streams the session's events is what replies. In a pipeline that nobody is watching, there is no person to judge the call, so `deny` is the correct reply.

Don't write the loop to respond `allow` to each pause just to keep the build moving. Blanket approval of paused calls is never the right handling in Managed Agents, whether the run is attended or not.